**Q: I'm new to caching with Claude. In the beta Messages API I see three usage fields that start with "cache". How do they differ?**

Each of the three fields in `BetaUsage` answers a different question. `cache_creation_input_tokens` counts the input tokens used to create the cache entry. `cache_read_input_tokens` counts the input tokens read from the cache. Both are a number with a minimum of 0, or null.

The third, `cache_creation`, is not a single count. It holds a `BetaCacheCreation` object, or null, that breaks the cached tokens down by TTL (time to live). Use the two counters to see how much was written and how much was read, and `cache_creation` for the split by TTL.